**Commit Message and Rationale: Create an Agent, Then Confirm It Is Listed**

*Summary:* add a smoke test that uses `ant`, the Claude API's CLI, against the beta agents resource.

```bash
AGENT_ID=$(ant beta:agents create \
  --name "My Agent" \
  --model '{id: claude-opus-5-6}' \
  --transform id --raw-output)

ant beta:agents list --transform "{id,name,model}" --format jsonl \
  | grep "$AGENT_ID"
```

*Why `--raw-output` in the first command.* `--transform id` picks one field with a GJSON path. The flag (also spelled `-r`) drops the quotes around that string, the way `jq -r` does, so the variable holds only the ID.

*Why `jsonl` in the second command.* The CLI walks through the pages of a list by itself, and this format writes every agent as one line of JSON. A `grep` hit is thus a whole record, shaped like this:

```jsonl
{"id": "agent_011CYixHhtUP...", "name": "Coding Assistant", "model": "claude-opus-5-6"}
```

*Why the path has no envelope prefix.* On list endpoints, `--transform` is applied to the items one at a time, so `"{id,name,model}"` names fields of an agent directly. `--format raw` is the exception, because it aims the path at the pagination envelope.

*Known limitation.* The list command's exit status does not validate the path. If someone later edits it so that it matches nothing in an item, that item prints unfiltered and the command still succeeds. Streams behave the same way. A list run with `--format raw` would exit with code 1 on a miss, as a single-resource command does.